Breaking Claude token consumption and spend down by model, by workspace, by API key, or by the user or service account that made each request became possible through a new beta API on October 29, 2026. It served both kinds of organization, Claude Enterprise and Claude Console, through `/v1/organizations/analytics/cost` and `/v1/organizations/analytics/usage`. Those dimensions worked as filters and as groupings. Anthropic named it the Usage and Cost Analytics API, and its beta header at launch was `analytics-usage-cost-2026-08-24`.